The model ID is the first thing to replace in a migration to Claude Sonnet 5.6. Older IDs include `claude-sonnet-5-5`, `claude-sonnet-5`, `claude-sonnet-4-6`, `claude-sonnet-4-5`, `claude-sonnet-4-20250514`, `claude-haiku-5-5` and `claude-haiku-4-5`. Each gives way to the Claude Sonnet 5.6 ID for the platform in use: `claude-sonnet-5-6` on the Claude API, or `global.anthropic.claude-sonnet-5-6` on Amazon Bedrock's `bedrock-runtime` endpoint. Code that refers to models through SDK constants gets the Claude Sonnet 5.6 constant by updating to the latest version of its SDK.